**Fixed parts and replaceable parts of a mounted repository in Claude Managed Agents**

Claude Managed Agents (beta, header `managed-agents-2026-04-01`) treats a GitHub repository as a *resource*: something declared when a session is created and mounted into that session's sandbox. The choice of repository and the credential for it have different lifetimes.

The choice of repositories is permanent for the session. Repositories stay attached for the session's whole lifetime, so a developer who wants different code mounted has to create a new session. The credential is the replaceable part. On a running session, the developer can list the repository resources and rotate their authorization tokens.

Rotation addresses a repository by its resource ID, a field named `id` (`ID` in C# and Go). That value has two origins. It is returned when the session is created, and it can be fetched later from `GET /v1/sessions/{session_id}/resources`. With the ID in hand, the Python SDK call is:

```python
client.beta.sessions.resources.update(
    repo_resource_id,
    session_id=session.id,
    authorization_token="ghp_your_new_github_token",
)
```

The resource ID goes first as a positional argument, and the session is identified by the `session_id` keyword. The new token should be a fine-grained personal access token with the minimum required permissions.

Starting a new session to change repositories has a consequence for stored data. Sessions are stateful resources, and each transcript persists until the developer deletes it. A team that replaces a session therefore still has the earlier transcript until it removes that transcript. The data-handling terms for Managed Agents apply to `/v1/agents`, `/v1/sessions` and `/v1/environments`.